**If restoring a backup wipes out a grant credential, won't my sessions simply stop calling that MCP server? I'm on self-hosted Claude Managed Agents.**

They keep calling it. A restore can remove a `wag` credential, the vault credential that has your server get an OAuth access token for an agent through workload authorization grants (WAG, in beta). Once it's gone, sessions call that credential's MCP server with another credential or with none at all.

A missing credential therefore doesn't work as a block on the MCP server. Before a rollback, save the API's record of each active `wag` credential. On a release that has grants, you then replace each credential that is missing or changed.